At a small consultancy, staff set up Claude Desktop by applying the company's configuration on their own machines. Gareth, the part-time administrator, then dropped a list of client servers into Claude Desktop's Linux file. Afterward, the settings that people had applied no longer took effect.

The list was the `sshConfigs` key, which adds named SSH connections to the environment picker, and it went in the wrong place for these devices. When the key is put in Claude Desktop's own profile, registry policy, or Linux file, the app stops reading the configuration that users applied.

On devices where users applied the configuration locally, `sshConfigs` belongs in Claude Code's managed settings. Gareth should move it there with two cautions. One invalid entry makes Claude Code drop the whole key without a message, and new Claude Code managed settings can replace Claude Desktop's policy, including the sandbox.